The mode indicator in the Claude Code VS Code extension sits at the bottom of the prompt box. Clicking it during a session switches the permission mode, which sets the actions Claude can take without asking first. Each label stands for a config value:

| Label | Mode |
| :- | :- |
| Manual | `default` |
| Accept edits | `acceptEdits` |
| Plan | `plan` |
| Auto | `auto` |
| Bypass permissions | `bypassPermissions` |

Auto is listed only when auto mode is available. Bypass permissions is listed only after the **Allow dangerously skip permissions** toggle is turned on in the extension settings.